**Rules in `.claude/rules/` (Claude Code)**

Rules are modular instruction files that live in `.claude/rules/`, and Claude Code loads them alongside CLAUDE.md, the file that adds project context. A rule can be path-scoped by putting `paths:` in its frontmatter, the block of YAML settings between `---` lines at the very top of the file. A path-scoped rule loads only on demand, for matching files, which keeps context lean.